**Two remedies for reduced search triggering on Claude Fable 5.1**

Search triggering refers to whether a model calls its search or retrieval tool for a question. At `low` effort, Claude Fable 5.1 triggers search less often than Claude Fable 5 and relies on memory more often. One remedy is to change effort mid-conversation, raising it only for the turns affected and leaving the rest of the conversation as it was. The other is a system prompt nudge toward verification. Which one fits depends on the case.